**Q: An editor friend wants a language model that writes in her magazine's house style. Is fine-tuning the kind of technique meant for that, and what's the catch?**

In principle, yes. Fine-tuning trains a pretrained language model further on additional data, and the model begins to represent and mimic the patterns and characteristics of that dataset. This makes it useful for adapting a model to a writing style, a specific domain or a particular task. The catch comes from the same mechanism: the dataset shapes the result, so she would need to consider the data carefully, along with its potential impact on the model's performance and biases. If she has Claude in mind, the Claude API does not currently offer fine-tuning, and her Anthropic contact is the person to ask about exploring it.